`X-IDENTITY-HEADER` is the request header that Azure App Service, Functions and Container Apps expect when a workload asks for its managed identity's Microsoft Entra token. Its value comes from the `IDENTITY_HEADER` environment variable. This Python GET fetches a token to exchange for Claude API access, where `<APP_ID>` is the audience app registration's client ID:

```python
import os
import requests

response = requests.get(
    os.environ["IDENTITY_ENDPOINT"],
    headers={"X-IDENTITY-HEADER": os.environ["IDENTITY_HEADER"]},
    params={"api-version": "2019-08-01", "resource": "api://<APP_ID>"},
    timeout=5,
)
response.raise_for_status()
token = response.json()["access_token"]
```

Add `client_id=<IDENTITY_CLIENT_ID>` to the params when the resource has several user-assigned identities.